Most of Kwame's design team talks in a private Slack channel, and he would like it covered by the morning summary from the daily-brief quickstart, a scheduled agent built on Claude Managed Agents in the anthropics/claude-quickstarts repository.

As shipped, the Slack app cannot read it. The app is defined in `slack/manifest.yaml`, and it asks for only two scopes, which are the permissions a Slack app holds: `channels:history` and `chat:write`. Reading private channels needs a third scope, `groups:history`, added to that manifest.

The quickstart's README tells users to read its security notes before making this change. Those notes explain that the agent reads text other people wrote, any of which can try to steer it, and that the bot's token can post to any channel the bot is in. Kwame reads them first, then adds `groups:history`.